On the back of an envelope, a developer at a board-game publisher works out what it would cost to test a Claude-powered rules explainer on 200 player questions. She eyeballs the prompt length, assumes a typical answer size, and is about to send the total to her manager.

The figure rests on guessed token counts, and such guesses are routinely off by 3-10×. A budget built on one could be several times wrong. For an eval of a Claude application, meaning a set of inputs run through the app and graded, a cost estimate has to be grounded in at least one measured run. She first gets her manager's explicit OK, since that is needed before any paid call. Then she runs at least one question through the real app, reads the `usage` that it records, and multiplies from that measurement.